Reading color values, font sizes and touch targets straight from Figma during an accessibility audit depends on a design tool connector being connected. Under the same condition, Claude is instructed to look at the design spec for component ARIA roles and keyboard behavior. These two conditional steps are defined in accessibility-review, the WCAG 2.1 AA audit skill that belongs to the Design plugin in Anthropic's knowledge-work-plugins repository.